**Handling a 403 when validating an external key in the Claude API**

When a request to validate an external key config against the customer's KMS (key management service) comes back with HTTP status 403, check `error.details.error_code` in the response body. The code listed specifically for the Claude API's Validate External Key endpoint with that status is `sandbox_egress_restricted`. Error handling should also cover the general HTTP errors, since any method, this one included, can return them.